Lena, the admin for a community theater's Claude Team account, has built a 25-item survey about AI habits and suspects nobody will finish it. The staff check-in that precedes a nonprofit's AI use policy for Claude, on Team or Enterprise, is an anonymous form with only three questions:

1. What are you already using AI for at work, if anything?
2. What would you want to use it for if you knew it was OK?
3. What type of data do you want to use with AI?

It ends with one optional field: "Anything else you'd like to share?" Lena's introduction should tell staff that their input will shape the policy, that there are no wrong answers, and that all responses are anonymous.